**Q:** So I was happily working in Claude Code all morning on our Claude for Government account, and suddenly every request fails with a 403 saying `Claude Code is not turned on for your organization`. Do I have to reinstall?

**A:** Reinstalling isn't the fix. The likely cause is that the **Claude Code** switch was turned off while your session was running. That switch sits under Product availability on the Claude for Government **Config** page and can be off at the tenant, organization, or directory group level. Ask your tenant administrator or organization owner about turning it back on at the level that turned it off. Once it is on again there, your next request succeeds. Claude Code in Claude for Government is in early access.